**Q: Since the Claude apps gateway's remote settings outrank local ones, isn't the gateway policy the selected source for every Claude Desktop tab?**

No, it depends on the session. Cowork and Chat sessions don't fetch the gateway policy, so the gateway's block isn't their selected managed settings source. A Code tab session does fetch it when two things are true: the policy's settings are under `code`, and the conditions for the Code tab hold. In that case the gateway's `code` settings become the selected source for that session. The distinction matters because Claude Code reads `parentSettingsBehavior`, the opt-in for merging settings Claude Desktop passes, only from the selected source.